**Why does one of my Claude Code cloud sessions appear in the Compliance API while the others don't?**

Project membership is the deciding condition. A Claude Code cloud session runs on cloud infrastructure instead of the user's machine, and the Compliance API generally leaves these sessions out. The remote session endpoints, which serve transcripts of sessions in the cloud, return a Claude Code cloud session only when it belongs to a project in the new projects experience.

The session you can see meets that condition, so check whether the missing ones sit outside such a project. Deletion is another cause: a deleted remote session is not listed, and the messages endpoint returns 404 for it.